**I'm writing a parser for the Claude API's daily artifact report. What does the top level of the response look like, and do I always need a pagination loop?**

A successful call to Get Artifact Activity (`GET /v1/organizations/analytics/artifacts`) returns HTTP 200 with a JSON object holding two fields. The `data` field is an array of artifact activity rows, and `next_page` is a cursor string or null. You need a loop only for grouped queries. Without `group_by[]`, every combination of `artifact_type` and `is_shared` comes back in full and `next_page` is always null. With `group_by[]`, results paginate: pass the `next_page` value back as the `page` query parameter, which is valid only with `group_by[]`. In that case `limit` sets the page size, from 1 to 1000 with a default of 100.